The time-matters statement is one half of the elapsed-time technique for Claude agents, and it can go in the first `user` message or in the system prompt. The other half is the elapsed time itself, shown to the model on every request. Together they make an agent finish sooner and cost less, but quality can slip. Anthropic measured an average DRACO score 4.1 points lower (single Claude Opus 5.5 agent, `medium` effort) and an internal physics score 3.0 points lower, so check the score on your own tasks before adopting it.